**No record, no direct routing**

With zero data retention (ZDR) or customer-managed encryption keys, the Claude API records nothing about which fallback model answered a conversation, so later requests aren't sent straight to that model. For all other requests, what gets kept is the model's ID plus a hash computed from how the conversation begins, and the content itself isn't stored. The feature that relies on this record is sticky routing, part of the server-side fallback beta.